# Design note: why MCP gained an `input validation errors` category

**Record.** SEP-1303, "Input Validation Errors as Tool Execution Errors", is a Standards Track proposal for the Model Context Protocol (MCP). @fredericbarthelet authored it, and it was created on 2025-08-05. Having reached Final status, it stands as a historical account of the accepted design and does not track later protocol changes. Authoritative requirements live in the current specification and its changelog.

**The problem.** MCP tools report failures either as Protocol Errors (JSON-RPC errors) or as Tool Execution Errors (tool results flagged `isError: true`). The 2025-06-18 specification placed two similar phrases on opposite sides: "Invalid arguments" counted as a Protocol Error, whereas "Invalid input data" counted as a Tool Execution Error. SEP-1303 found this ambiguous and traced inconsistent implementations, and lost error feedback, to it.

**The decision.** The proposal makes two changes. First, "invalid argument" disappears from the Protocol Error list. Second, all failures to validate tool arguments become Tool Execution Errors, with `invalid argument` and `invalid input data` merged under `input validation errors`. In the revised text, Protocol Errors remain standard JSON-RPC errors for issues like unknown tools and server errors.

**Expected gains.** SEP-1303 names four:

1. More tasks get completed, since models can fix validation errors without human intervention.
2. Users see fewer failures and get results faster.
3. The design draws on the strength of modern LLMs at understanding and responding to error messages.
4. API calls drop, because a model that corrects itself on the first error needs fewer retries.